Out of habit, the developer of a campsite-availability assistant reaches for a secret string to write into the Terraform file that defines her Claude Managed Agents setup. The beta `anthropics/anthropic` Terraform provider on the Claude API offers better options, and which one fits depends on where Terraform runs.

On her laptop she signs in with `ant auth login`. In the project's pipeline she uses a Workload Identity Federation profile, chosen through `ANTHROPIC_PROFILE`. An API key comes last and is meant only for cases where neither of those works.

Whichever she ends up with, keys and tokens stay out of the provider block, because a saved plan would contain them. The block carries the required organization ID and no secret:

```hcl
variable "organization_id" {
  type = string
}

provider "anthropic" {
  organization_id = var.organization_id
}
```